**The 64 MiB ceiling on Inference hooks request bodies**

64 MiB is the largest body the Inference hooks protocol allows. Transcripts go to the AI security server untruncated, though the model's context window keeps bodies under about 10 MB in practice. Common defaults sit far lower: nginx `client_max_body_size` is 1 MB and Express `express.json()` is 100 kB. A body that gets rejected counts as a webhook failure. In a Claude Enterprise organization with failure handling set to **Allow the request**, that oversized prompt would reach the model uninspected.